A recruiting assistant loses access to one recruiter's applicant-tracking account, and all the developer knows is that the token renewal failed. Before emailing the recruiter, she wants the reason.

Claude Managed Agents (beta) has a diagnostic call for `mcp_oauth` credentials, the OAuth logins for MCP servers stored in a user's vault of credentials. The endpoint is `POST /v1/vaults/{vault_id}/credentials/{credential_id}/mcp_oauth_validate`. In the Python SDK:

```python
validation = client.beta.vaults.credentials.mcp_oauth_validate(
    credential.id,
    vault_id=vault.id,
)
print(validation.status)  # "valid", "invalid", or "unknown"
```

The TypeScript method is `client.beta.vaults.credentials.mcpOAuthValidate(...)`. Read `status` on the result first, since the right action depends on the error type. Only `invalid` calls for asking the recruiter to re-authorize. With `unknown` the developer waits and retries, and with `valid` nothing needs doing.